Organizations invoiced through Anthropic sales follow their own rule when the monthly Claude API credits from a Claude Max, Ultra, or Team plan run out. Any usage beyond those included credits is billed as usual. This differs from an organization that is not invoiced and has no credits left: there, API requests stop until the next monthly credits arrive unless someone purchases credits or turns on auto-reload.